Working in TypeScript, the lone developer of a board-game café reservation system wants an agent to start with the project's `main` branch already on disk. Her open question is which secret belongs next to the repo address.

A `github_repository` entry in the `resources` array of a Claude Managed Agents session clones the repo before the agent begins:

```ts
const session = await client.beta.sessions.create({
  agent: agent.id,
  environment_id: envId,
  resources: [
    {
      type: 'github_repository',
      url: 'https://github.com/owner/repo',
      authorization_token: process.env.GITHUB_TOKEN,
      checkout: { type: 'branch', name: 'main' },
    },
  ],
});
```

`checkout` selects the `main` branch. The value in `authorization_token` is the repo clone token, a GitHub Personal Access Token with repository access. It is not the GitHub MCP credential. If the agent should also open pull requests, it needs GitHub MCP server access, whose OAuth credential sits in a vault passed through `vault_ids`.